A legal operations manager is asked by several attorneys whether they can reach their case material from Claude. Her team already uses Epiq AI, and her first question is about access: will the rules that decide who may see what still hold?

The Claude marketplace listing for the Epiq AI plugin speaks to this directly. It states: "Ensure data security and governance with the same Epiq AI permissions and controls." By the listing's account, the plugin applies the permissions and controls that Epiq AI uses when it surfaces project and matter information in Claude. This is the listing's claim about how the plugin handles security and governance. She can read the statement herself at claude.com/marketplace/plugins/epiq-ai, the same page that carries the "Add to Claude" link.